Rafael, a platform engineer, changed how long his servers keep agent conversation files on disk and expected the copies in his object store to follow the same schedule. They didn't.

With the Claude Agent SDK, the two locations have separate lifetimes. Local transcripts under `CLAUDE_CONFIG_DIR` are swept by the `cleanupPeriodDays` setting. That sweep is independent of a `SessionStore`, the adapter that mirrors transcripts to external storage, and the SDK never deletes from the store on its own. Rafael needs his backend's expiry or lifecycle mechanism, or scheduled cleanup, for the stored copies.

He should choose that period carefully. A run resumed from the store leaves no local transcript, since its temporary config directory is deleted at run end. For those runs the store's retention is the only retention there is.